**Go, Java, Rust and Ruby: the null form of fallback `speed`**

The `speed` field on a fallback entry, which names the Claude model that takes over after a refusal, can be sent as `null`. Four SDKs write it as follows.

| SDK | Code |
| --- | --- |
| Go | `ExtraFields: map[string]any{"speed": nil}` |
| Java | `.speed(Optional.empty())` |
| Rust | `Nullable::Null` |
| Ruby | `{model: model, speed: nil}` |

A null speed yields a standard-speed retry in client-side fallback. Server-side fallback reads it as standard only with the `server-side-fallback-2026-07-01` beta.